**Q: If I bump Claude's effort up, what is it doing during the extra wait? And what do I give up by turning it down?**

With the effort setting raised in Claude Chat or Cowork, Claude thinks longer, makes more tool calls and checks more of its work before answering. It might try one approach, look over its own output and redo whatever didn't work, and all of that can happen before the first reply shows up on your screen.

Turning effort down produces a quicker, more direct pass. The thinking is briefer and there are fewer checks, so Claude comes back to you sooner. What you give up is that additional round of trying and verifying.